**Q: I keep seeing the name Trustfull. What is it, in simple terms?**

Trustfull is a fraud intelligence platform. Its listing on the Claude marketplace describes it as helping organizations detect and investigate fraud, and it does this using signals drawn from three kinds of identifiers: phone numbers, email addresses and IP addresses. An organization with one of those identifiers can get risk signals about it from Trustfull, either to spot fraud or to look into a case. Trustfull also has a connector for Claude, which brings its fraud intelligence and risk assessments into Claude so that users can retrieve the signals there.